**Mantic scenario tools in Claude: what are they called?**

There are four: `propose_scenarios`, `add_scenarios`, `get_forecast_scenarios` and `get_scenario_cdfs`. All four appear in the tool list on Mantic's page in the Claude marketplace, where Mantic is presented under the tagline "Explore judgemental forecasts". Each name includes the word "scenario", in the plural for the first three and in the singular for `get_scenario_cdfs`. That last tool is distinct from `get_forecast_cdf`, which is one of Mantic's forecast tools. The listing describes Mantic as helping users examine cumulative probability distributions, among other things, and names the scenario tools without giving a description for each one.